A figure of 4.5 million monthly active users headlines one of Anthropic's customer case studies. The same study reported AI interactions delivered in traditional Korean for three kinds of use (entertainment, companionship and productivity) and described a company quickly narrowing the distance to bigger rivals in the Asian market. The customer behind these results was WRTN, which aggregates consumer AI services in South Korea and Japan and achieved them using Claude.